`platform.claude.com/settings/organization` is the address of the Organization settings page in the Claude Console. An individual Console account must set up an organization there before it uses the Admin API, because an individual account can't create an Admin API key. The step also comes before any call to the legacy Usage and Cost API, whose endpoints are part of the Admin API.